An agent on your self-hosted Claude Managed Agents server may be paused by a daily check, or new high-risk sessions may turn up, and you will want to know. Notifications of both events arrive by email, which depends on a mail server having been connected to the server once. For this reason, the best practices for risk detection, the daily review of agent sessions by Claude Haiku 5.5, include configuring the server for email.